When a client lists chat metadata through the Claude Compliance API, it states the API version in one header and may add a key in another. The version goes in `anthropic-version`, for example with the value `2026-10-21`. The header that can be omitted is `x-api-key`. Both belong to the List chats endpoint, which is reached with a GET request to `/v1/compliance/apps/chats`.